**New to this: do I need to rotate anything when upgrading self-hosted Claude Managed Agents to 0.20.0? A colleague also mentioned something about ping, which confused me.**

Both items are security checks for the upgrade.

On rotation: earlier releases could expose secrets, so check which secrets to replace. The new archive's `CHANGELOG.md` is also worth reading for security fixes that call for replacing keys.

The ping check applies on Kubernetes. Some network plugins let pings bypass network policies, which means that sandboxes might be able to send data out in pings even with policies in place. Check that pings are blocked in your cluster instead of assuming that your network policies cover them.